**Q: The check run on my pull request says some REVIEW.md files didn't fit. Every team here has written its own. Is there a size cap?**

There is. In Claude Code's Code Review, the subdirectory `REVIEW.md` files for the paths a pull request changes should stay within 150,000 bytes in total. The root `REVIEW.md` isn't counted in that total. Because the total depends on the changed paths, a pull request that spans many teams' folders adds up more files than a narrow one.

When the check run reports that some files didn't fit, shorten them. A good first cut is general project context, which belongs in `CLAUDE.md`. Keep each `REVIEW.md` to instructions that change review behavior.